**The PR Review Toolkit plugin: what it is and how it is organized**

PR Review Toolkit is a plugin listed in the Claude plugin marketplace on claude.com. A pull request, usually shortened to PR, is a proposed set of code changes submitted for review before it joins a project. The plugin is built for reviewing those changes, and it does so through a suite of six specialized agents intended to make pull request reviews thorough.

The plugin divides review by subject. Each agent concentrates on a single aspect of code quality, and there are six aspects: comment accuracy, test coverage, error handling, type design, code guidelines, and simplification opportunities.

The agents carry names that match those aspects:

1. Comment Analyzer, for the accuracy of comments.
2. PR Test Analyzer, for test coverage.
3. Silent Failure Hunter, for error handling.
4. Type Design Analyzer, for type design.
5. Code Reviewer, for code guidelines.
6. Code Simplifier, for opportunities to simplify.

A developer reading a review from PR Review Toolkit can therefore tell which dimension a finding belongs to. A note about an out-of-date comment falls under Comment Analyzer, while a note about an untested path falls under PR Test Analyzer.

The marketplace listing for PR Review Toolkit on claude.com showed 114,856 installs.